Claude Mythos 5.2 is listed for Resumable Messages on a single AWS option, Amazon Bedrock (bedrock-runtime). Resumable Messages are the Messages API beta that pauses a long turn and continues it in a later request using a resumption token. The lists for Amazon Bedrock and Claude Platform on AWS omit this model. Two limits come with bedrock-runtime: the feature works through InvokeModel only, not Converse, and it isn't available in AWS GovCloud.